**A session refers to an upload by ID**

A file resource in Claude Managed Agents identifies its file through `FileID`, so a `data.csv` on your disk first has to become an uploaded file with an ID. In Go, open it with `os.Open`, defer its `Close`, and pass the open handle to the SDK. The response's `ID` then goes into the session's file resource. The beta method performing the upload is `client.Beta.Files.Upload`.

```go
csvFile, err := os.Open("data.csv")
if err != nil {
    panic(err)
}
defer csvFile.Close()
file, err := client.Beta.Files.Upload(ctx, anthropic.BetaFileUploadParams{File: csvFile})
```